`computer_toolset_20260801`, Anthropic's toolset for computer use in which each action is a member tool, sets rules for results and for execution order. Every `tool_result` that answers a member call carries the same `toolset_name` as the call:

```
toolset_name: "computer"
```

Member calls in a turn run sequentially, and they stop on the first failure. These rules are described in the Anthropic Computer Use Demo README.